A risk that a product manager is already handling generally stays out of a leadership update, unless the executives need to know; the list is reserved for risks where help is wanted. The status color, meanwhile, should be an honest judgment rather than the answer leadership hopes for, and Yellow counts as good risk management instead of failure. This guidance comes from the executive tips in the stakeholder-update skill of Anthropic's Product Management plugin.